**Q: I've used domain filtering on Claude's Messages API web tools for a long time. Is Managed Agents any stricter about what goes in those lists?**

Yes, in three ways that concern the list contents. On a Managed Agents toolset, the `allowed_domains` and `blocked_domains` lists for `web_search` and `web_fetch` follow rules that the Messages API does not impose:

1. **Size:** each list stops at 64 domains.
2. **Characters:** entries must be ASCII. The Messages API accepts Unicode entries, though it recommends against them.
3. **Paths:** domains listed for `web_fetch` cannot include a path.

Separately from the lists, `max_uses`, `citations` and `cache_control` are not available on the Managed Agents toolset. Status differs too: web domain restrictions are in Beta in Managed Agents, behind the `managed-agents-2026-04-01` header, and Available in the Messages API.